Four setting names cover the domain and ID of a Claude Enterprise MCP tunnel. Helm values use `tunnel.domain` and `tunnel.id`. Docker Compose uses `TUNNEL_DOMAIN` and `TUNNEL_ID`, set in the first host's `.env`. To correct one, have an Owner (Owner or Primary Owner) read the values on the correct tunnel's page in claude.ai, replace each value that is wrong, and hold off on deploying the edit. These instructions cover a research preview tunnel only from release 3.0.0 onward.